A self-improving loop is used by many of the agents Anthropic deploys, according to its article "Don't let infrastructure slow down your agent build" (December 14, 2026). In the loop, a second agent looks for common failure modes across many transcripts of the first agent's runs and turns the most important ones into evals. It then hillclimbs, or iterates against those evals, by adjusting the first agent or its architecture. Some evals should stay outside the loop as a holdout set, which shows whether the agent is improving or overfitting.